**The 10-minute margin for refreshing a customer's access token**

A customer access token with more than 10 minutes left doesn't get refreshed by Anthropic's Python sample for Claude Platform Linked billing, which is part of the Claude Platform OAuth beta. The caller simply receives the stored token and its expiry time. The margin is the constant `REFRESH_MARGIN_SECONDS = 600`, so the schedule should run more often than every 10 minutes for each customer. To refresh early, before the token enters the margin, the caller passes the keyword argument `force=True`. Both paths go through the sample's `refresh_connection()` function.

```python
# Scheduled call: refreshes only inside the margin
access_token, expires_at = refresh_connection(connection_id)

# Early refresh
access_token, expires_at = refresh_connection(connection_id, force=True)
```